**What is the recruiting-pipeline skill in Anthropic's HR plugin actually for?**

The `recruiting-pipeline` skill is one of the skills in the human-resources (HR) plugin, which lives in Anthropic's GitHub repository anthropics/knowledge-work-plugins. A skill in that plugin is domain knowledge that Claude uses automatically when it is relevant. This one tells Claude to help track and manage the recruiting pipeline, meaning the series of stages a job candidate moves through, from sourcing at the start to offer acceptance at the end. Its description opens with the words "Track and manage recruiting pipeline stages." The HR plugin is designed primarily for Cowork, Anthropic's agentic desktop application, and it also works in Claude Code.